**A scan state that says nothing about member access**

A dashboard that labels each Claude Enterprise plugin version "withheld" or "not withheld" from its scan data will meet one state it cannot classify, because the Plugins API response does not reveal the answer. Asking to serve a version in that state, with content scanning on, prompts another check of the scan whose result sets the reply: `400 scan_failed` when the scan could not run, `503` when there is still no result to be had. The state is `content_scan` with `status` `errored` and `reason` `scan_unavailable`.